A purchasing clerk is already signed in to a dozen vendor sites in her usual browser and dreads repeating every login inside Claude Desktop.

On third-party (3P) deployments, her administrator can set `builtinBrowserDataImportEnabled` to `true`. This boolean, available since version 20.12914.0 and not available in the Admin Console, lets users import another browser's cookies so that sites in the built-in browser open signed in.

The clerk confirms the import on her computer, then chooses the browser and the sites. Claude can then use those sites signed in as her, under the same site policy and safety check as before.

From Chrome-based browsers, the import also copies the chosen sites' saved data. On Windows, only Firefox cookies can be imported. If the administrator turns the key off later, imported cookies stay until they expire or the clerk clears the browser's data.